Guest reviews at a hotel chain are sorted by a Java service on Claude Opus 4.5. To skip chatty introductions, it writes the first words of the model's answer itself, and it requests JSON scores through `output_format`.

Writing the start of the answer is an assistant prefill. For Claude Fable 5.2, code from Claude Opus 4.5 or earlier replaces prefills with system prompt instructions, such as telling the model to begin directly with the result. The format parameter becomes `output_config.format`, whose name varies by SDK:

- Java and PHP: `outputConfig.format`
- Ruby: `output_config.format_`
- C# and Go: `OutputConfig.Format`

This service therefore uses `outputConfig.format`. One exception applies: an organization with customer-managed encryption keys sends neither the old parameter nor the new one, and validates the JSON in its own code.